**Q: So I was reading through a Cowork transcript that I pulled with the Claude Compliance API, and a few text blocks in the user's messages are blank and marked `added_as_context: true`. What am I looking at?**

Those blocks are withheld notes. Claude's apps can add notes for the assistant to a user's message without showing them to the user. When you retrieve the transcript of a remote session (a Cowork session running in an Anthropic-managed cloud environment), some of these notes are withheld, and each such `text` block is returned empty with `added_as_context: true`. The behavior belongs to this endpoint:

```http
GET /v1/compliance/apps/sessions/remote/{claude_remote_session_id}/messages
```

The withholding does not cover all added text. Other added text is returned in full.